Setting `eager_input_streaming` to `true` on a user-defined tool in a streaming Claude API request changes when and how the tool's input arrives. Fragments begin from the moment Claude starts a parameter, and joined together they form the full tool input. Compared with standard buffered streaming, where the API buffers and validates each value first, these fragments are typically longer and have fewer breaks in the middle of a word.